**Q: I'm still learning Managed Agents. Is a "vault" a place to store the agent's documents?**

Not quite, although the name might suggest it. In Claude Managed Agents (beta), vaults are the authentication feature: you use them to register per-user credentials, and you do so when creating sessions. Reach for a vault when a session needs the credentials of a particular user. Documents follow a different route. Files for the agent to read and process are uploaded and mounted in the sandbox, and the files it produces are written to `/mnt/session/outputs/`. A quick way to sort them: per-user credentials call for vaults, and input data calls for adding files.